**Q: A colleague told me Anthropic's marketing plugin advises keeping about a fifth of the content calendar unscheduled. True?**

Your colleague has it right. The plugin's campaign-plan skill, which generates a campaign brief when you run `/campaign-plan`, recommends leaving 20% of calendar slots open for reactive or opportunistic content. The advice is the sixth and final step of the skill's calendar planning process, titled "Build in flexibility." It follows the steps for starting with milestones, working backward from go-live dates, mapping content to funnel stages, batching by theme and balancing channels. In a calendar with 20 slots, for example, four would stay open.